A firewall rule can shrink the exposure of an AI security server, yet it can't replace signature verification: the permitted addresses also carry Anthropic egress traffic unrelated to Inference hooks. A rule built from Anthropic's inbound ranges would be incomplete as well. For this Claude Enterprise-only feature, the blocks to allowlist come from the published outbound IP ranges, and they are `160.79.104.0/21` and `153.61.216.0/21`.